A logistics analyst builds a pipeline step that sorts incoming shipment notes into categories overnight, with no human watching. He runs it through Claude Code, but the job isn't coding, and a coding assistant's default identity doesn't match it.

A replacement flag suits this case. In the Claude Code CLI, `--system-prompt` swaps the entire default system prompt for inline text, and `--system-prompt-file` swaps it for a file's contents. They are meant for tasks where the surface, identity, or permission model differs from Claude Code's own:

```bash
cat notes.txt | claude -p --system-prompt-file ./custom-prompt.txt "Categorize these notes"
```

The `-p` flag prints the response without interactive mode.

Replacement has a cost. It drops all of the default prompt, including tool guidance and safety instructions, so he takes responsibility for writing whatever the task still needs into his own prompt.